Eight Claude models reject forced tool use, the setting where `tool_choice` has type `tool` (a named tool) or `any` (a tool Claude picks): Claude Fable 5.2 and 5.1, Claude Mythos 5.2 and 5.1, Claude Opus 5.6 and 5.5, and Claude Sonnet 5.6 and 5.5. The Claude API returns a 400 error for both types on them, whatever the thinking settings are. These models need an alternative, such as leaving `tool_choice` at `auto` and asking for the tool in a `user` message. Other models accept forced tool use.